**Briefing for teams adopting the On-Call Kit's merge-queue reference**

*What ships.* Anthropic's anthropics/oncall-kit repository, a reference implementation that is not maintained, includes `skills/triage/references/merge-queue.md`. The file is a worked example filled with fictional content from the kit's webshop-CI universe.

*What replaces it.* The Mine phase of `oncall-setup` drafts the real reference from the team's own incident history. If merge-queue trouble is not a failure class that the on-call handles, the file should be deleted.

*What stays the same.* The drafted reference keeps the example's structure: Symptoms, First checks, a Correlation table in which every row has provenance, Known causes, and Escalation.

*How First checks is arranged.* In the example, the checks are ordered. Queue depth versus throughput comes first, followed by whether the pull request at the head of the queue is stuck, then a timeline of recent changes, and last a merge wave check. Triage stops when the timeline explains the symptom.

*Where the timeline comes from.* The timeline check asks what changed during the window and names four kinds of change: merges to pipeline definitions, CI-infra deploys, flag ramps and runner capacity events. It points to placeholders and not to products:

```
(sources: {{deploys}}, {{flags}}, {{code}})
```

This matches the kit's general design. No skill, meaning a markdown instruction file that tells Claude how to do one job, names a specific vendor. Skills refer to capabilities, and a generated file, `STACK.md`, maps each capability to the tool that the team's channel has connected.